At the end of every Claude Code cloud session, Hannah's script archives the workspace. On her largest repository the job needs about two minutes, which is more time than it is given.

Her script is the `post-session` hook of the self-hosted runner, the process that executes sessions on her hosts in a self-hosted environment (public beta, Team and Enterprise plans). The hook's time budget is `60` seconds by default and is set with `--post-session-hook-timeout-sec <n>`. It applies on every session end, including runner shutdown.

```bash
claude self-hosted-runner \
  --environment-secret-file /etc/runner/secret \
  --hooks-dir /opt/runner/hooks \
  --post-session-hook-timeout-sec 180
```

The flag counts seconds, while the paired variable counts milliseconds. The same three minutes are written `SELF_HOSTED_RUNNER_POST_SESSION_HOOK_TIMEOUT_MS=180000`, and a value of `180` there would mean 180 milliseconds.